Firmware engineers chat with a Rust-based debugging companion for hours, and each request grows heavier. Its maintainer searches the crate for the convenient conversation object that Python colleagues use and finds none.

Anthropic's Rust SDK has no thread helper, but it does accept the `thread` request parameter. Message threads, a Messages API beta in which the server briefly stores the conversation, are therefore usable with manual bookkeeping. Send the header `message-threads-2026-08-12` on every request. The first request includes full `messages`, `system`, `tools` and `"thread": {"type": "create"}`. Later ones omit `system` and `tools`, carry only new messages, and add:

```json
"thread": {"type": "continue", "previous_message_id": "<previous response id>"}
```

Continue from the latest response `id` each time. Keep every message locally, and after a 404 whose `error.details.error_code` is `thread_not_found`, replay the full conversation in a new create request.